A developer on an e-commerce team has been asked to review a support-ticket add-on before colleagues start using it with Claude. His first question is simple: exactly which actions does it make available?

For the Unthread plugin in the Claude marketplace, the listing names six tools:

```
get_current_user
list_conversations
get_conversation_by_id
get_time_series_analytics
list_custom_fields
get_custom_field
```

Going by their names, one concerns the current user, two concern conversations (listing them and fetching one by ID), one concerns time series analytics, and two concern custom fields (listing them and fetching a single one). These sit behind what the listing says Unthread does from Claude: searching conversations, monitoring SLAs (service level agreements) and analyzing support metrics. He can confirm the list at claude.com/marketplace/plugins/unthread.